**Adding a second AWS account's Bedrock allotment**

A second AWS account's Amazon Bedrock allotment becomes available to the Claude apps gateway through an additional upstream in `gateway.yaml`, one per account. The pod's identity, used by the empty `auth: {}`, covers the first account. The other can be reached with static keys:

```yaml
  - name: bedrock-acct2
    provider: bedrock
    region: us-east-1
    auth:
      aws_access_key_id: ${ACCT2_AKID}
      aws_secret_access_key: ${ACCT2_SK}
```

A bearer token in `auth:` is another choice. For short-lived credentials, the setting to add to the upstream is `assume_role`.